One sourdough class handout gets photocopied year after year at a cooking school, and the developer automating new handouts has been told to "make them like that one." No written standards exist.

An outcome in Claude Managed Agents (beta) requires a rubric, a markdown document of criteria that a grader scores one by one, so the standards have to be written down. Claude can help draft them. Give Claude the known-good artifact, here the sourdough handout, and ask it to analyze what makes the content good. Then turn that analysis into a rubric. If the analysis points to timings and visual cues, the criteria might read "Every step states a duration" and "Every step describes how the dough should look." This middle-ground approach often produces better results than writing criteria with no example to start from.